**Claude went quiet in an old thread**

After a long seasonal break, a ski resort's events manager, Lena, posts in a months-old Slack thread and Claude doesn't answer. A channel where Claude used to reply unprompted is silent too.

Her organization uses the Enterprise plan's **Retention period for Claude Tag sessions**, which deletes inactive sessions of Claude's work in Slack. After such a delete, an old thread, or a channel with **Respond automatically** on, may need a mention before Claude responds again. Lena mentions Claude in each place.

Other effects can follow a delete. Members may need to allow their personal connectors in a channel again. A paused routine (a scheduled or run-once task) that ran in a deleted session may need to be set up again. For teams running sessions in a self-hosted environment, work that a session hasn't pushed from the runner can be lost.